Kofi is the only developer at a small furniture retailer, and nobody else reviews his cloud setup. He is about to put an inventory app on AWS and is uneasy about a careless setting slipping into the configuration unnoticed.

The Deploy on AWS plugin, found in the Claude plugin marketplace, deals with security at two points in its workflow. The first is code generation: when the plugin writes the Infrastructure as Code, meaning the CDK or CloudFormation files that define the AWS resources, it applies security defaults. The second comes later: a security check runs before every deployment. Because the check precedes every deployment, it covers Kofi's first launch and also each later deployment that he runs through the plugin.